API keys are not affected when you log out of all active Claude sessions. The logout, started from Settings > Account on the web version of Claude, ends sign-ins in web browsers, on mobile devices, in desktop applications, in Claude Code and in tools such as Claude in Chrome and Claude in Slack. Its reach stops at those sign-ins, and your API keys remain as they were.